**Giving your Mac terminal folder access so Claude Code can start**

To let a terminal app read a folder that macOS is blocking, first try a full restart: press Cmd+Q, relaunch the app, go back to the folder and start `claude`. Use `ls` as the test. Should it keep failing there, enable that folder for the terminal app under **System Settings > Privacy & Security > Files and Folders**, and open the terminal afresh afterward. These are the recovery steps for Claude Code's `EPERM` working-directory error on macOS.